**Tiny differences everywhere in a replayed conversation**

A comparison of two consecutive Claude API requests may show no large edit, only many small ones across messages: a number formatted differently, a trimmed string, altered whitespace inside text, a coerced key. Such drift comes from passing history through the app's own classes, for example with `from_dict` and `to_dict`, from re-encoding it as JSON, or from calling `.strip()`. Each change is still an edit for preserved thinking, which verifies earlier `thinking` blocks against the conversation before them. Keep the JSON as it went over the wire and send that again. The pattern is `reserialized`, kind `blocks_modified`.